The new-user test of sign-up from your connector (Signing in with Claude beta) checks that clicking **Continue with Claude** creates an account in your product. It has two preconditions on your side. Your product must hold no account with the email address of the Claude account used for testing, and the browser must not be logged in to your product. When you finish, clean up in three moves: remove the connector from Claude, delete the account that the test created in your product, and log out.